An operations analyst at a design firm is asked on Wednesday morning what kinds of artifacts people in the organization created on Tuesday. Her manager does not want one lump total. He wants to see the day's creation activity separated by type of content.

The Claude API has a beta endpoint for this, called Get Artifact Activity, which belongs to the organization analytics API. It returns artifact-creation activity for a given day, broken out by MIME type, the standard label that identifies a content format. That matches both parts of her request: the day is Tuesday, and the MIME type breakdown supplies the split by kind.

She calls it with a GET request to this path:

```
GET /v1/organizations/analytics/artifacts
```

Since Get Artifact Activity reports on a given day, she asks it about Tuesday.